Developers who build solutions on NetSuite SuiteCloud, working with SuiteScript and SDF and following best practices, have a plugin for that work on the Claude marketplace. It carries the name NetSuite SuiteCloud, and its page is claude.com/marketplace/plugins/netsuite-suitecloud. On the question of compatibility, the marketplace page states: "This plug-in is compatible with Claude."